**One script in my Agent Skill deletes things. I'd normally add an "Are you sure? (y/n)" prompt. What do I do when an agent is running it?**

Drop the prompt, because agents run in non-interactive shells and a confirmation menu would hang the script indefinitely. Put the safeguards in flags instead.

For destructive or stateful operations, an Agent Skill script can offer a `--dry-run` flag, which lets the agent preview what will happen. You should also think about safe defaults: consider whether the destructive operation should require an explicit confirmation flag such as `--confirm` or `--force`, or some other safeguard. The protection that you choose should be appropriate to the risk level of the operation.